`xhigh`, the effort level between `high` and `max`, is what Anthropic recommends for most coding and agentic work with Claude Opus 4.7. The recommendation, dated April 16, 2026, applies especially to intelligence-sensitive tasks such as designing APIs and schemas, migrating legacy code and reviewing large codebases. Anthropic says `xhigh` provides strong autonomy and intelligence without the runaway token usage that `max` can produce on long agentic runs.